**Briefing: Anthropic's webinar "Claude IT Setup for Nonprofits"**

"Claude IT Setup for Nonprofits" is a webinar from Anthropic, available on demand, that Anthropic describes as a working session. Its audience is whoever administers Claude at a nonprofit. That person might be an IT lead, might work in Security, or might simply be the staffer who ended up holding the admin login. The featured speakers are Aarushi Karandikar, who works in Applied AI at Anthropic, and Steve Simon, a Member of Technical Staff at Anthropic.

The content is organized around a setup path with five phases, and the webinar presents them in the sequence in which an administrator should carry them out:

1. Identity and sign-in
2. Data settings
3. Features
4. Launch
5. Bringing existing accounts into the organization

Alongside that sequence, the session shows where each setting is located in the Claude admin console, the interface that holds the controls an administrator uses during setup. It also points out which settings need a decision from the nonprofit's leadership before the administrator changes them.

Attendees leave with a checklist that names every step and gives the console path for each one. The webinar teaches them to use that checklist to test and verify their setup before the rest of the team is invited. Anthropic states the goal as moving an organization from "provisioned" to "configured and in use".